A new program manager has just been told her company connected its portfolio tool to Claude, and she is unsure what to type. The listing for the Dragonboat plugin offers three sample requests. The first is a search: "Show me all initiatives that are at risk." It returns at-risk items with owners and health status. The second creates intake: "Create intake from this meeting note and assign to me." It parses notes into structured intake items. The third is an agentic workflow with more than one step: "Find Q2 2026 portfolio items for the Platform team and create a slide deck." It filters the data, here by quarter and team, and hands off to generate a presentation. All three depend on a Dragonboat account with MCP enabled.